An infrastructure engineer at an architecture software company scripts her Anthropic organization setup in shell with the `ant` CLI. She now wants to register an encryption key that her company manages itself, and she is looking for the right call to add to the setup.

Claude Platform calls these customer-managed encryption keys (CMEK). The Admin API handles CMEK external keys at `/v1/organizations/external_keys`. In the Python SDK (releases from August 26, 2026 on), the accessor is `client.beta.organization.external_keys`, with two methods: `create` registers an external key and `validate` checks it. The TypeScript SDK spells the sub-resource `externalKeys`.

Unlike members or workspaces, this resource has no listed `ant beta:organization` command. For this step she switches from the CLI to an SDK script, or calls the REST path with curl. A curl request needs an `anthropic-version` header, for example `2026-10-21`, along with her admin credential.